**Haiku 5.5, thinking disabled, `block_binding` set: 400. What's wrong?**

The combination isn't supported. On Claude Haiku 5.5 through the Claude API, `block_binding` works only with adaptive thinking:

```json
"thinking": {"type": "adaptive"}
```

Claude Haiku 5.5 does accept `thinking: {"type": "disabled"}` at effort `high` or below, but sending that together with `block_binding` is a 400. As a result, `drop_block`, the mode that discards thinking blocks failing the preserved-thinking prefix check instead of rejecting the request, is unavailable while thinking is disabled. Either switch to adaptive thinking, or remove `block_binding` from requests that turn thinking off.